The production bundle has grown after a reporting feature went in, and a frontend engineer wants to know whether the graphs push the app over its size limit. For Canopy, the JIRA-like app specified in the Canopy build plan in Anthropic's archived riv2025-long-horizon-coding-agent-demo repository, they do not count: the technical-quality success criteria cap build output at under 500KB gzipped, excluding charts. The same list sets the rest of the engineering bar. It asks for a clean, modular React component architecture and efficient DynamoDB queries with proper design of GSIs (global secondary indexes). The app must not leak memory during extended use, must handle errors consistently, and must show loading states for all async operations. Optimistic UI updates, which show a change before the server confirms it, are expected where appropriate.